A freelance bookkeeper has just added a document extension to Claude Desktop. He asks for his first document to be processed, and a browser window opens. He had not clicked any link, and he wants to know whether something went wrong.

Nothing did. The extension is Nutrient DWS, a local Claude Desktop extension for document processing with Nutrient, and this is its documented behavior. It opens a browser for OAuth, an authorization flow, on the first request that uses the Nutrient API. The condition matters: the trigger is the first request that calls the Nutrient API, and the bookkeeper's processing request was that request.

What he does next is go through the OAuth step in the browser that Nutrient DWS opened. Anyone setting up the extension can expect the same browser window at that point.